The social-content-engine skill in Anthropic's small-business plugin gives Claude a firm rule for showing Canva designs: never re-embed `design.canva.ai` URLs, which expire within minutes. It offers two main alternatives. Claude can let the native Cowork carousel render the tool result automatically, or it can export each design through `POST /exports` and embed the permanent export URL. The final fallback is a link to the design's permanent edit URL:

```
https://www.canva.com/d/{design_id}
```